Checkly MCP, Checkly's official MCP (Model Context Protocol) server, has six account tools in its Claude marketplace listing. Three concern entitlements and members:

- `get-account-entitlements`
- `list-account-members`
- `invite-account-member`

The other three concern account environment variables:

- `list-account-environment-variables`
- `get-account-environment-variable`
- `create-account-environment-variable`

Going by their names, four of the six get or list information, one invites a member, and one creates a variable.